A gain of over 23 percentage points separated two Anthropic models on the company's internal Real-World Finance evaluation, which covers roughly 50 investment and financial analysis use cases. The lower score belonged to Claude Sonnet 4.5, which had been Anthropic's state-of-the-art model only a few months before. The higher score, according to what Anthropic reported on February 5, 2026, belonged to Claude Opus 4.6.